**Someone disabled our key by accident overnight and has since turned it back on. Will the Claude Messages API calls that bounced get processed now?**

Not by themselves. While a workspace's customer-managed encryption key (CMEK) is disabled, Messages API requests in that workspace return a 400 error with the code `cmek_key_disabled`. Re-enabling the key restores access to the data it protects, but the requests that failed during the disabled period aren't retried. If your application logged its errors, search for `cmek_key_disabled` to find the affected calls, then send again the ones you still need.